**Do Managed Agents agents vanish when my PHP request ends? PHP forgets everything between requests, so I figured I'd have to rebuild the agent each time.**

The agent outlives your request. In Claude Managed Agents an agent is persistent: you create it once and refer to it by ID afterwards. What your application has to remember is the ID that `$client->beta->agents->create` returns. Save it somewhere your request handlers can read, then pass it to every later session:

```php
$session = $client->beta->sessions->create(
    agent: $storedAgentId,
    environmentID: $storedEnvironmentId,
);
```

Both variables here hold IDs you saved earlier. Keep `agents->create` out of the request path entirely; the create call belongs in setup.